A wedding photographer working alone is tired of using one app to log hours, another to bill clients and an email folder for receipts. He asks what a single bookkeeping product would need to cover. SuperBooks, the bookkeeping software for freelancers and small teams listed in the Claude marketplace, names six areas: bank transactions with AI categorisation, invoices, customers, a receipt inbox and document vault, a time tracker, and financial reports. His hours belong in the time tracker, his bills go out as invoices, the couples who hire him are kept as customers, and his lens-rental receipts go in the receipt inbox. The bank transactions come with AI categorisation, and the financial reports cover the business's figures.